**`claude_code.safety_event` is no longer sent**

`claude_code.safety_event` is an OpenTelemetry event that Claude Code has stopped sending. Versions v2.1.312 and later don't emit it, and no setting turns it on. In v2.1.307 through v2.1.311 it recorded cases such as a check refusing a tool call. To track refused tool calls now, use `claude_code.tool_decision`, the event logged when a tool permission decision is made, with `decision` set to `"accept"` or `"reject"`.